A build plan for the Long-Horizon Coding Agent Demo, an archived Anthropic project from AWS re:Invent 2025, needs somewhere to say which layers to build first, which implementation paths are critical, how the monorepo is structured and what its build dependencies are. It also needs to record performance considerations and how the application gets tested: unit, integration and e2e, along with the tools for each. In anthropics/riv2025-long-horizon-coding-agent-demo, the file `prompts/BUILD_PLAN_TEMPLATE.md` gathers these technical decisions and constraints under the element `<key_implementation_notes>`.